**Q: I'm new to AI support tools. What can Intercom's Fin actually do, in broad strokes?**

Anthropic's case study on Intercom describes four capabilities, which it calls the "four pillars" of high-quality AI support. Intercom integrated Claude into its AI agent Fin around them:

- **Knowledge:** Fin uses a company's entire knowledge base to generate accurate answers about its products and services.
- **Behavior:** Fin matches each business's tone of voice while following that business's policies and procedures.
- **Actions:** Fin can act on behalf of customers, for example by processing refunds and managing account changes.
- **Insights:** Fin provides AI-generated analytics across the entire support operation, which helps businesses identify areas for improvement.